**Q: I assume Curative's contracting agent only does things that a written policy spells out. Correct?**

No. Gwen, Curative's provider-contracting agent that runs mostly on Claude Opus, has taken steps on its own. When providers asked for a flyer to share internally, Gwen produced one with its Python tool, although no policy told it to. In another case, the front desk at an in-network practice turned away a Curative member. Gwen asked the office to train its staff and afterward checked that the member got in. Curative's advice from these episodes is to watch what an agent starts doing on its own and make sure that it matches your risk profile.